Stage managers at a touring theater company let a Claude agent look up venue details freely, but they want a say before it changes a crew call time. The developer's workaround is one global confirmation pop-up that fires on every tool call, and the crew has grown tired of it.

Permission policies in Claude Managed Agents fit better. They come in three types: `always_allow`, `always_ask` and `auto`, and `auto` has three outcomes. Because policies support per-tool config, the venue lookup can use `always_allow` while the call-time tool uses `always_ask`.

To see how a call was treated, the developer reads two fields that events carry: `evaluated_permission` and `evaluation`. The Permission Policies documentation under `https://platform.claude.com/docs/en/managed-agents/` on platform.claude.com lists the three `auto` outcomes and explains how policies work on custom tools, worth reading if the call-time tool is custom.